Step 1 of the deal-screening skill in Anthropic's anthropics/financial-services repository is called "Extract Deal Facts". Working from a CIM (confidential information memorandum), teaser or description, Claude is told to pull out the company's name, location and sector/subsector, plus a 1-2 sentence account of what it does. It also extracts financials (revenue, EBITDA, margins, growth rate), the deal type, and the asking price or valuation, meaning the multiple and, if stated, the enterprise value. The remaining items are seller motivation (why selling now), whether management is rolling or exiting, key customers and concentration risk, and obvious red flags.